Walking the span tree beneath a Claude for M365 `agent.query` span reveals no child span for an attached file. The add-in reports every upload outside the turn's tree, as a separate root `CLIENT` span, so an analyst links it to the turn by comparing timestamps within the same `session.id`. Either sign-in produces the span. It includes the user's address as `user.email` only when the user signed in with a Claude account or through Claude for Government. In an OpenTelemetry collector, search for the span name `file.upload`.